**Two Claude Platform on AWS services, two IAM roles**

Suppose one service opens a server-held Claude conversation under its IAM role on Claude Platform on AWS, and a second service with a different role sends the next turn. The Messages API can refuse to continue, because the request does not come from the conversation's creator. A change of organization, workspace, user or service account has this effect. Use one IAM role or user on AWS, and one API key and workspace in general, for all turns of a message thread (beta). The failure is a 404 with `thread_not_found`.